**I've scripted invites for a Console organization before, using `developer` as the role. Now I'm doing the same for Claude Enterprise. Can I reuse it as is?**

Change the role first. For a Claude Enterprise organization, the `role` parameter of the Claude API's Create Invite endpoint (`POST /v1/organizations/invites`, beta organization API) accepts `user` and `managed`. The values `developer`, `billing`, and `claude_code_user` are on the list for Console and API organizations, not the Enterprise list. Watch the scopes as well: an invite with the `managed` role requires the `write:rbac_groups` scope in addition to `write:members`, so `write:members` alone is not enough for it.

```json
{
  "email": "user@example.com",
  "role": "managed"
}
```